**Which skills actually get a friendly name in Claude Enterprise skill analytics? And what's the "Unknown skill" line?**

In responses from Get Skill Usage (`GET /v1/organizations/analytics/skills`), the readable name lives in `skill_display_name`. It resolves for two kinds of skill: those shared with the organization, and those delivered by the organization's own plugins, meaning its plugin marketplaces and its library. Plugin skill names appear with the 'plugin:' prefix removed. The row whose name is the literal 'unknown' is a bucket, and it receives the fixed label 'Unknown skill'. Even an organization skill can come back null if its name can no longer be found (after deletion, for example) or if display-name resolution is not enabled for your organization.